**`TryPickCompaction` (Anthropic C# SDK, beta)**

`TryPickCompaction` is the `BetaContentBlock` method that detects a compaction block in a beta Claude API response and returns it as a `BetaCompactionBlock`. A match does not prove success, because `Content` on that block is null if compaction failed. The value of `Content` can hold secrets, so it should be neither displayed nor written to logs. Test it for null and report only the outcome of that test.

```csharp
if (block.TryPickCompaction(out BetaCompactionBlock? compaction))
{
    Console.WriteLine($"compacted: {compaction.Content is not null}");
}
```